Code is not the starting point for a Claude support chatbot. A team begins by asking whether its support work is a fit for Claude at all. It then sketches how and when customers should interact with Claude, because that outline helps reveal technical requirements. Next it splits the outlined conversation into its separate tasks. Anthropic's customer support agent guide groups these planning steps under the heading "Before building with Claude".